A nonprofit volunteer requests a short clip for social media and says nothing about picture quality. The QuickDesign skill, in the anthropics/claude-plugins-community repository, has Claude ask a resolution and cost question when two conditions hold: the brief did not specify resolution, and the cost multiplier is at least 2x. The question, "Render at which resolution?", goes through the `AskUserQuestion` picker under the header `Resolution`.

Three options follow. 1080p is recommended as the standard for UGC reels, at ~480 credits per 12s segment. 720p is cheaper at ~360 credits; the skill says the quality loss is visible on large screens but fine for social-only use. Auto lets Seedance, the video model, pick based on the reference image's aspect, which is usually 1080p.